**I assumed `DO_NOT_TRACK` always kills the sync of my claude.ai skills and plugins into the Claude Code terminal. Still true?**

Not on v2.1.341 or later. Automatic sync of the skills and plugins enabled for your claude.ai account normally needs feature-flag fetching, the step where Claude Code gets feature switches from Anthropic. If `DISABLE_TELEMETRY` or `DO_NOT_TRACK` is the only thing that turned fetching off, sync can still run from v2.1.341, provided the other sync requirements for skills and plugins are met. On older versions, or with fetching off for another reason, it doesn't.

One plugin limitation remains whenever fetching is off: `claude plugin details` won't show a plugin's permissions, and no permissions warning appears when you install or enable one.